Say a company called Example Corp buys API access from you, and you want its Claude API requests attributed to it. The company goes in `name`, the resale relationship is expressed as `access_type="passthrough"`, and a reference such as `cust-123` goes under `reference_id` in `external_user_details`. These are arguments to the Python SDK's `client.user_profiles.create`, and the new user profile's ID is then read from `profile.id`.

```python
profile = client.user_profiles.create(
    name="Example Corp",
    access_type="passthrough",
    external_user_details={"reference_id": "cust-123"},
)
profile_id = profile.id
```